A technical writer who codes on the side built a helper agent that proofreads release notes. It has access to far more tools than proofreading needs, and he has been pasting the house style rules into its instructions by hand.

In the TypeScript Agent SDK, two optional fields of `AgentDefinition`, the configuration of a programmatically defined subagent, address these problems. `tools` is an array of the tool names available to the agent. When `tools` is left out, the agent inherits every tool available to subagents, which explains his helper's wide access. Preloading Skills into the agent's context is the job of a different field, `skills`, an array of skill names.

```typescript
const proofreader: AgentDefinition = {
  description: "Use to proofread release notes",
  prompt: "You proofread release notes.",
  tools: proofreadingToolNames, // a string[] of tool names
  skills: ["house-style"]
};
```

Here `house-style` stands for the name of his own skill.